To find a Claude Tag setup link that you sent and nobody has used, first ask whether Claude already has a connector for that service. Without one, there is no connector page to look at, so the pending link sits on the **Claude's connectors** tab in **Organization settings > Claude Tag**, in the list called **Setup links waiting for a teammate**. With one, open the connector's page and check the **Access from** table of credentials. The link has a row there showing **Setup link waiting for a teammate**, which changes to **Setup link expired** after it lapses.